A pipeline that breaks when `report.pdf` fails to arrive needs Claude itself to be able to confirm delivery. With the Claude API's code execution tool, the captured `file_id` entries go to your application in the result's `content` list, and Claude doesn't receive that list. The remedy is a prompt asking for generation, copy, and listing in the same command, since each Bash call gets its own empty output directory:

```bash
python /tmp/make_report.py && cp /tmp/report.pdf "$OUTPUT_DIR/" && ls "$OUTPUT_DIR"
```

Seeing the filename in that listing verifies that the file is in `$OUTPUT_DIR`, where the tool description already tells Claude to put shared files.